Filing an issue, submitting a pull request or joining a discussion is enough to hold a place in the governance structure of the Model Context Protocol (MCP) project. Nobody has to approve the person first, and formal membership is not required. An individual who takes part in any of these ways is called a Contributor under SEP-932, the Specification Enhancement Proposal created on 2025-07-08 that formalized MCP governance and that is preserved as it was accepted.